Anthropic's guide "The AI Investment Firm" has a front-office chapter on portfolio management and deals that casts Claude as a chief of staff for the book or the portfolio. The people working with Claude in this role are portfolio managers and the deal partners who lead transactions at private-markets firms. Claude ranks the morning's news by exposure, answers questions about positions and portfolio companies, and runs scenarios in the analyst's model. The intent, according to the guide, is that sizing and pricing decisions are based on the team's own numbers.